**Q: I've been writing skills for Anthropic's small-business plugin. My understanding is that there's a set order for presenting an owner's options, and that suggesting a rival product is off the table even when we lack their tool. Correct?**

Correct on both points. The plugin's connector neutrality rule (`shared/connector-neutrality.md`) fixes the sequence for onboarding and the router as "We have it, or we connect it, or we fall back." The options go in that order, they are said once, and the trade-off takes one line. The rule also says never to pitch a competing tool because the plugin's own is missing. For tools outside the file's category table, the same file points to `build-connector`, which checks the connector directory first and connects through Zapier otherwise.